A data engineer who collected product details from many websites needed a model for pulling out the fields, and she had to balance accuracy, response time, and cost. She looked for a company that had tested this. Intuned, a browser automation platform, used Claude to power data extraction within its cloud platform, as described in Anthropic's May 30, 2024 announcement of tool use, the feature that lets Claude interact with external tools and APIs. Faisal Ilaiwi, Co-Founder at Intuned, spoke about Claude 3 Haiku with tool use: "After accessing the model and running our benchmarks on it, we realized the quality, speed, and price combination is unmatched." The judgment rested on Intuned's own benchmarks. Ilaiwi added that Haiku was helping Intuned scale its customers' data extraction tasks.